Claude Opus 5.5 is "the first model we'd default to at medium effort", said one customer quoted on Anthropic's Claude Platform page. Effort is the platform setting for how hard Claude works on a task. In that customer's testing, Opus 5.5 matched Opus 5 on high effort while using 20 to 25% fewer output tokens.